**Q: Our team's MCP server speaks Streamable HTTP at a plain `http://` address. Is either of those a blocker for Claude's MCP connector?**

The transport is fine, but the address is not. The MCP connector, the beta Messages API feature that links Claude to remote Model Context Protocol servers, supports two transports: Streamable HTTP and SSE. Your server can stay on Streamable HTTP.

The scheme has to change. Each entry in the `mcp_servers` array needs a `url` string, the field is required, and its value must start with `https://`. A valid entry looks like this:

```json
{
  "type": "url",
  "url": "https://example-server.modelcontextprotocol.io/sse",
  "name": "example-mcp"
}
```

The server must also be publicly exposed through HTTP.